**How do I turn my checkout of anthropic-sdk-python into something distributable, and what comes out of the build?**

Run one of two build commands in the Anthropic SDK for Python repository:

```sh
$ uv build
# or
$ python -m build
```

Building creates two files in the `dist/` directory. One is a `.tar.gz` that contains the source files. The other is a `.whl`, a wheel file, which can be used to install the package efficiently. To install it, point pip at the wheel:

```sh
$ pip install ./path-to-wheel-file.whl
```

Here `./path-to-wheel-file.whl` stands for the path of the wheel your build produced.